**The Claude apps gateway's drain window**

The drain window is the time a Claude apps gateway replica gives in-flight requests and streams to finish after its orchestrator sends `SIGTERM`, as happens in a rolling restart or a scale-in. It lasts 25 seconds by default, and the replica stops accepting new connections. Any requests still open at the end are closed, and the gateway logs a warning that contains `drain window over after`. Draining requires gateway v2.1.274 or later.